**Questions from a registry builder about clinical-note-extract**

*Does the skill suit dataset work?* The clinical-note-extract skill in Anthropic's anthropics/healthcare repository lists chart-abstraction, registry and cohort datasets built from unstructured clinical text among its uses. Requests that call for it include "abstract this chart", "pull structured data from these notes", "extract [variables] from this note" and "what does this note say about [field]".

*How does it relate to registry abstraction?* The skill presents itself as the extraction primitive beneath registry abstraction, and likewise beneath care-gap reasoning, adverse-event detection, trial-eligibility screening and prior-authorization evidence assembly.

*Can it handle a large set of notes?* The `extract-batch.js` workflow carries note text inline in `args`, which limits it to a few dozen notes per call. Bigger corpora go through a script that reads files in trusted code and launches one tool-disabled extraction per note with the same rules:

```
bun <this skill dir>/scripts/batch.ts <notes-dir> <schema.json> records.jsonl
```

Validation then works over `records.jsonl`.

*What does each field contain?* The worker supplies `{value, span, location, presence?, temporality?, experiencer?, null_reason?, unit?}`, where `span` is the supporting passage of the note. Validation adds `span_verified` and the result of the field's check, such as `code`/`code_status`/`display` for terminology or `range_flag` for range.

*Where do results go?* The skill has Claude offer to save records and the report in `~/.claude/data/healthcare/clinical-note-extract/<run-id>/`. That folder is local working state rather than an archive, and its records hold any PHI (protected health information) that was in the notes. Copying it to a shared drive or external system requires the user's explicit instruction, and Claude is to tell the user that the folder can be deleted after they have what they need.